Starting from a near-empty `sandbox-exec` profile, a platform engineer at a game studio wants to know which programs must be allowed to execute. The profile belongs to the studio's corporate launcher, which starts Claude Code for Code sessions in Claude Desktop on 3P on macOS.

On top of Apple's `bsd.sb` profile and `process-fork`, the sandbox must allow running and reading at least these:

- the Claude Code engine that Claude Desktop passes to the launcher, a path under `~/Library/Application Support/Claude-3p/claude-code/`
- `/bin/sh`, and `/bin/bash` because `/bin/sh` runs it
- `/usr/bin/plutil`
- the user's login shell
- the `apiKeyHelper` command, which prints a fresh gateway token
- the programs that users' commands need, such as `git`

Each program goes in by its resolved path. This list is a minimum for execution; the profile also needs separate read, write and connect permissions.